**The three-step audio example in the Zoom plugin's Windows Meeting SDK architecture guide**

The architecture guide for the Zoom Windows Meeting SDK ships in the partner-built Zoom plugin in the anthropics/knowledge-work-plugins repository. It demonstrates its implementation pattern by building audio mute and unmute in three steps. First, the developer reads the feature's header file. Second, the developer implements the event listener, a class whose callbacks the SDK calls when events occur. Third, the developer uses the feature by getting the controller, registering the listener with `SetEvent`, and calling controller methods.

```cpp
IMeetingAudioController* audioCtrl = meetingService->GetMeetingAudioController();
audioCtrl->SetEvent(new AudioEventListener());
audioCtrl->MuteAudio(0, true);
```